A Python developer is benchmarking a sports-recap generator and wants every test call served from US data centers. His first idea was to change the AWS region in his environment, but that only selects the gateway endpoint.

On Claude Platform on AWS, the Anthropic-operated offering reached through an AWS account, the `inference_geo` parameter chooses where inference runs for a request. With the Python SDK's `AnthropicAWS` client and Claude Opus 5.6:

```python
from anthropic import AnthropicAWS

client = AnthropicAWS()
message = client.messages.create(
    model="claude-opus-5-6",
    max_tokens=1024,
    inference_geo="us",
    messages=[{"role": "user", "content": "Hello!"}],
)
print(message)
```

The client takes `AWS_REGION` and `ANTHROPIC_AWS_WORKSPACE_ID` from the environment. Setting `"us"` keeps inference within US data centers at a 1.1x pricing multiplier. The parameter works on Claude 4.6 and later models, and earlier ones return a 400 error.